**I'm new to the Zoom Video SDK. The camera and mic buttons in my Flutter app don't always match what's really happening, especially after the session reconnects. Any pointers?**

Three checks for inconsistent media controls appear in the Flutter troubleshooting guide of the Zoom plugin for Claude. Start with permission states: camera, mic, and storage where it is needed. Next, re-check helper availability after a session reconnect, which is the situation you describe. Finally, drive status updates from events rather than from optimistic UI assumptions. An optimistic UI changes a button as though the action had already succeeded, and the guide prefers that the displayed status follow the events instead.